Regular permissions mode, a choice on the **Mode** tab of Claude Code's `/sandbox` panel, means that being sandboxed earns a Bash command no automatic approval. Your allow rules and the current permission mode determine the outcome, as in the normal permission flow. In settings, this mode corresponds to `sandbox.autoAllowBashIfSandboxed` being `false`. That value is the default in v2.1.324 and later, so an unset key produces it. Earlier versions defaulted the key to `true`, which ran most sandboxed commands without a prompt.